**Q: Total beginner with Claude here. I opened the "Claude on Google Cloud" course and I'm not sure where to begin. I don't even know how to log in from code or keep a chat going across several messages.**

Begin with "Accessing Claude with the API", which is the starting point for fundamentals in this Claude Academy course. Both of your gaps are covered there: logging in from code falls under API authentication, and keeping a chat going falls under conversation management. The same section teaches basic requests, system prompts and structured output generation. Those five topics make up the fundamentals, and later sections of "Claude on Google Cloud" move on to prompt evaluation, tool use, retrieval augmented generation and agents.